**Anatomy of an assistant turn, and why it matters for thinking block clearing**

Picture Claude Haiku 5.5 working on a scheduling task through the Claude API. It reasons, calls a calendar tool, reasons again about the result, and replies. A single assistant turn of this kind can contain several content blocks, for example when tools are used, and several thinking blocks, for example with interleaved thinking. Over many turns, the `thinking` blocks add up.

What becomes of them depends on the model unless the request says otherwise. Claude Haiku 5.5 and later keep all prior thinking by default, and so does every Fable and Mythos model. Claude Haiku 4.5 and earlier keep thinking only for the turn in progress.

The `clear_thinking_20251015` strategy puts the decision in the developer's hands. It is part of context editing, a beta feature enabled with the header `context-management-2025-06-27`. The choice is a trade. Preserving more thinking blocks from earlier assistant turns maintains the continuity of Claude's reasoning, whereas clearing them more aggressively recovers context space.

Space is worth recovering for reasons beyond cost and limits. Context is finite, its returns diminish, and irrelevant content degrades the model's focus. For the scheduling agent, reasoning about a meeting that was booked many turns ago may be such content, while reasoning about an unresolved conflict may deserve to stay.

The clearing itself happens in the API, before the prompt reaches Claude. Thinking block clearing is configured independently of the other server-side strategy, tool result clearing (`clear_tool_uses_20250919`), so the agent can clear thinking on its own terms whatever it does with calendar results.